Some product failures frustrate users without producing a logged error. To catch them, a team can schedule Claude to look at its key flows every hour for that kind of frustration and to flag whatever is new. The Claude marketplace listing for the Fullstory connector proposes this standing job and calls it "silent-failure watch."